A cell culture scientist has been converting Vi-CELL BLU files one at a time, and her company's data engineer now wants code that can do the same job inside a pipeline. She doesn't write Python herself.

Anthropic's instrument-data-to-allotrope skill, in the bio-research plugin, converts instrument files to Allotrope Simple Model (ASM) format and can also generate standalone Python parser scripts for scientists to hand off to data engineers. The export is done with a command such as:

```bash
python scripts/export_parser.py --input "data.csv" --vendor "VI_CELL_BLU" --output "parser_script.py"
```

Here `--input` is the data file, `--vendor` names the instrument, and `--output` is the script she passes along. The skill describes the exported script as having no external dependencies beyond pandas/allotropy, including inline documentation, able to run in Jupyter notebooks, and production-ready for data pipelines.